An agronomy startup's Python backend asks Claude to draft crop rotation plans. The team wants careful reasoning, a ceiling on the job that the model knows about, and a streamed response, all in one call.

The Anthropic Python SDK does this with a task budget, a beta feature that gives Claude an advisory token allowance for the whole agentic loop:

```python
client = anthropic.Anthropic()

with client.beta.messages.stream(
    model="claude-opus-5-6",
    max_tokens=128000,
    output_config={
        "effort": "high",
        "task_budget": {"type": "tokens", "total": 64000},
    },
    messages=[
        {"role": "user", "content": "Propose a rotation plan for these fields."}
    ],
    betas=["task-budgets-2026-03-13"],
) as stream:
    response = stream.get_final_message()

print(response.usage)
```

The stream call works as a context manager, and `get_final_message()` returns the finished response. Both `effort` and `task_budget` live inside `output_config`, while `max_tokens` stays a separate top-level parameter. The `betas` list supplies the required beta header.